An IT administrator at a logistics company keeps a list of Claude Code plugins that staff may install. To save review time, he plans to approve any plugin whose bundled tests come back green, reasoning that the tests ran in an isolated space anyway.

That shortcut misreads what `claude plugin eval` (Claude Code v2.1.269 or later) does. The command scores a plugin's behavior against test cases, each a prompt plus pass/fail graders. Its run isolation limits what the agent under test, meaning the Claude session answering the prompt, can reach. The isolation is not a boundary against the plugin's own code.

A passing suite measures how reliably the plugin leads Claude to the right outcome, and it says nothing about whether the plugin is safe. He has to decide on trust separately, and before the run, because `claude plugin eval` loads the plugin on his machine as him.